**Claude Tag settings audit: what it fits and what it doesn't**

The Claude Tag settings audit, run through the Claude Tag API (beta, Claude Enterprise organizations only), fits three situations. One is Claude behaving in a Slack channel in a way you can't explain. Another is needing to locate where access to a sensitive system is attached. The third is having to report Claude's configuration for every channel. Identifying the person who changed a setting falls outside it; Claude Tag Activity Feed events serve that purpose.